Gym members text a booking bot things like "put me in the earliest spin class tomorrow." The bot's first version lets Claude look up the timetable once and then quits, so nothing ever gets reserved.

It needs a tool use loop on the Claude Messages API. A `stop_reason` of `tool_use` means Claude is calling a tool and expects the result. The code runs the tools, appends Claude's content as an assistant message, appends the results as a user message, and asks again. Any other stop reason ends the loop. In Python, with `execute_tools` as the developer's own function:

```python
def complete_tool_workflow(client, user_query, tools):
    messages = [{"role": "user", "content": user_query}]
    while True:
        response = client.messages.create(
            model="claude-opus-5-6",
            max_tokens=1024,
            messages=messages,
            tools=tools,
        )
        if response.stop_reason == "tool_use":
            tool_results = execute_tools(response.content)
            messages.append({"role": "assistant", "content": response.content})
            messages.append({"role": "user", "content": tool_results})
        else:
            return response
```

This loop doesn't support async tools, whose calls can still be running when it exits.